Six months ago, a landscaping-bid software company moved a contractor's requests to the Claude API workspace it keeps for clients Anthropic accepted, and nobody has looked since. The on-call runbook has no entry for it.

That gap matters. The contractor is an end customer who applied to Anthropic for zero data retention (ZDR) on Covered Models, and Anthropic can withdraw such an approval. The Claude API returns no error when a request goes through the wrong workspace, so the company's logs would show no failure.

The fix is a scheduled job. It retrieves each end customer's user profile and reads `programs.efs.features.data_retention_exemption.status`. While the value is `active`, the traffic stays in the workspace with ZDR. Once it's no longer `active`, the company sends that contractor's requests through the workspace with 30-day retention again.